A token cost of zero in a Claude API cost report can distort a derived rate, since dividing zero by a token count gives a rate of zero. In the Usage and Cost Analytics API, this reading appears on rows whose `service_tier` is `priority`. Anyone computing effective per-token rates from the `/v1/organizations/analytics/cost` and `/v1/organizations/analytics/usage` endpoints removes those rows and calculates from the remaining service tiers.